Three clients in the beta Anthropic Rust SDK reach Claude through Amazon's cloud, and two Cargo features cover them. For Claude Platform on AWS, enable `aws` and import `anthropic::platforms::aws`. For Amazon Bedrock with `bedrock-runtime`, import `anthropic::platforms::bedrock`, and for `bedrock-mantle`, import `anthropic::platforms::bedrock_mantle`. Whichever Bedrock module you pick, the feature to enable is the same one, `bedrock`.

```bash
# Claude Platform on AWS
cargo add anthropic --features aws
# Either Amazon Bedrock client
cargo add anthropic --features bedrock
```